**Tempted to delete `"profiles": ["host"]` from our Security posture OCSF events, since no machine is described. Safe? And where's the actor type kept?**

Keep it. An OCSF (Open Cybersecurity Schema Framework) profile is an optional set of attributes, and `host` is the profile that carries `actor`. Because the OCSF 1.6.0 mapping for Compliance API Security posture activities fills in `actor`, it adds `host` to `metadata.profiles`. The activity's `actor.type` is copied unchanged to `unmapped.actor.type`:

```json
{
  "metadata": { "profiles": ["host"] },
  "unmapped": { "actor": { "type": "user_actor" } }
}
```

That value tells you which kind of actor, such as `user_actor` or `system_actor`, the activity reported.